Three kinds of output about a Common Room contact require real signals behind them: openers for a conversation, an inferred persona and an assessment of engagement. Claude is told to withhold all three when the record is sparse, or when the person was found only in Prospector, the lookup used for people not in the workspace. The requirement is set by contact-research, one of the skills in the Common Room plugin in the anthropics/knowledge-work-plugins repository.